**`httpx2` as the HTTP layer of `anthropic` 1.x**

`httpx2` is the API-compatible, maintained fork of `httpx`, with the same classes and the same behaviour. Version 1.x of the `anthropic` Python SDK for the Claude API uses it in place of `httpx`. The switch affects only `httpx` objects that are handed to the SDK or received from it. Plain values are unaffected, so this code needs no edit when upgrading from 0.x:

```python
from anthropic import Anthropic

client = Anthropic(timeout=30.0, max_retries=3)
```